**Columns in the Claude for Manufacturing bad actor ranking?**

The bad actor ranking, the batch mode of the plugin's breakdown-diagnosis skill, gives each asset a row with seven columns:

- The asset, named in the plant's own vocabulary per the `## Plant context` block
- Total downtime minutes over a stated window
- Failure count over that same window
- MTTR, the mean time from down to running again
- The most common reason code, with the share of events it accounts for
- A recurring theme from close-out notes, where the notes support one
- History coverage

The skill singles out the close-out notes theme as its differentiated column.